Fatima is opening a small law office and wants an automated receptionist to take calls while she is in court. GoHighLevel needs text that tells the agent how to behave, and she has never written anything like it.

That text is the agent's instructions, also called its prompt. The `write-agent-instructions` skill in MakeBox's AI Agents for GoHighLevel plugin for Claude writes, improves or changes the instructions of an AI chat bot, SMS bot, phone agent or AI receptionist for a business. It is meant for use when someone asks to write a prompt or instructions for a bot.

An AI receptionist is one of the four kinds named, so Fatima's case fits. Because the skill also improves and changes instructions, it applies again when she wants to revise the first version after her services change.